**The `is_interrupt` field (Python Agent SDK)**

`is_interrupt` is an optional `bool` on `PostToolUseFailureHookInput`, the input for the `PostToolUseFailure` hook that the Python Agent SDK (`claude-agent-sdk`) calls when a tool execution fails. It is True when the failure reached Claude Code as an abort rather than as an error the tool reported. The field does not signal a call to `interrupt()`: cancelling a running tool that way does not fire the hook, and the tool result carries the interruption message instead.

```python
# Excerpt from PostToolUseFailureHookInput
is_interrupt: NotRequired[bool]
```